Where does the setting go? The engineer on a ski resort's trip-planning assistant has heard that Claude can reuse the resort guide that accompanies every guest question. She is staring at her TypeScript request object, unsure whether the switch belongs on the client, inside the guide text or somewhere else.

The feature is the Claude API's automatic prompt caching, which makes repeated context cheaper on later requests. It is enabled with `cache_control: { type: "ephemeral" }`, a top-level field of the `client.messages.create` request. It sits beside `model`, `max_tokens`, `system` and `messages`.

```typescript
const response = await client.messages.create({
  model: "claude-opus-5-6",
  max_tokens: 16000,
  cache_control: { type: "ephemeral" },
  system: resortGuideText,
  messages: [{ role: "user", content: "Which lifts suit beginners?" }],
});
```

From that position, the field has the API cache the last cacheable block. The first request is billed at full cost, and subsequent ones pay less for the cached portion.